Thinking blocks are portable: a block that came from one Claude model or platform may be included in a request to another. The rule is to send each block unchanged. A thinking block holds the summary of the work Claude did before answering. When the receiving model can't read a block, the API drops it and does not bill for it.